**The `401` `authentication_error` on `POST /v1/oauth/token`**

A `401` `authentication_error` is the response Claude Platform gives when Workload Identity Federation (WIF) denies a token exchange, the call in which a workload trades a JWT from its identity provider for a short-lived Anthropic token. This error is opaque on purpose. Its message reads `Authentication failed` every time, whichever validation check rejected the JWT. The actual deny reason is recorded on the attempt's entry in the authentication history in the Claude Console.